A hobbyist moves her server from a laptop to a rented machine. She changes the address it listens on so that claude.ai can reach it, and now it won't start.

That refusal is built into the TypeScript MCP server for Claude Managed Agents (`managed-agents/mcp-server-typescript` in anthropics/claude-quickstarts). Its HTTP entrypoint, `src/server-http.ts`, uses bearer auth with Host and Origin checks, and it binds the loopback address `127.0.0.1` by default. It refuses to start on another `HOST` until `ALLOWED_HOSTS` is set.

`ALLOWED_HOSTS` is the public hostname clients will use, and it appears in `.env.example`. She sets it to her machine's public hostname and starts the server again with the new `HOST`. She should also set `ALLOWED_AGENT_IDS` before deploying, since without it the bearer token can list, read and run every agent in the workspace.